`--allowedTools`, the Claude Code flag that lets Claude use listed tools without a permission prompt, takes entries in permission rule syntax. In that syntax, `Bash(git commit *)` ends with a space and an asterisk, and it matches `git commit` with or without arguments. The space is important. Written as `Bash(git commit*)`, the rule would also match `git commit-tree`.

```bash
--allowedTools "Bash(git commit *)"
```